**Custom model ids that the desktop Code tab passes over**

Sofia's personal Claude Code settings hold a gateway address and, beside it, a subagent model id of `team-fast`. She also works in Claude Desktop's Code tab on Anthropic's API, and there the custom id seems to have no effect.

That is intended. Claude Code 2.1.332 (November 25, 2026) changed Claude Desktop's Code tab on Anthropic's API to ignore certain model ids when they sit in the user's own settings beside a gateway address. Four kinds are affected: default, side-request, alias and subagent model ids. An id is ignored under this rule when it doesn't start with `claude`.

`team-fast` fails that test. If Sofia wants the Code tab to stop skipping the entry for this reason, she needs an id that begins with `claude`, as `claude-sonnet-5-5` does.